The `migrate` subcommand of the `claude-api` Agent Skill moves a codebase to a newer Claude model. A whole-project run looks like this:

```text
/claude-api migrate this project to the latest Claude Opus model
```

Naming a scope in the prompt limits the migration to part of the project. The scope can be a directory or specific files:

```text
/claude-api migrate everything under src/ to the latest Claude Opus model
/claude-api migrate apps/api.py and apps/worker.py to the latest Claude Opus model
```